A job-board team gave its agents a small note-saving function that replies with whatever text it was given. During review, someone asks whether that echo could let an agent open an address nobody supplied.

It could. In Claude Managed Agents (beta), `web_fetch` opens only URLs that appeared through an accepted source. In a multiagent session, a URL from another agent counts only if it reached that agent through such a source. The result of a directly called custom tool is one, even if Claude wrote the text and the tool just repeated it.

With async tools, Claude calls custom tools from scripts, and two steps come first: Claude reads that the script has ended, then writes the whole URL in a message or later script. The URL can then count, even for an echoing tool, unless the result is marked `is_error: true`. Keep `allowed_domains` set on `web_fetch`.